**A hallway conversation about where Claude Fable 5.2 belongs in a product**

"We have a live chat box and a market-study agent," Priya said. "Can Claude Fable 5.2 run both?"

Tomas shook his head at the chat box. "Its comparative latency is Moderate, the same as Claude Opus 5.6. Claude Sonnet 5.6 is rated Fast and Claude Haiku 5.5 Fastest. Those labels rank the current lineup. What users feel depends on prompt length, output length and thinking effort, so we should measure."

"And the bill?"

"Per million tokens, Claude Fable 5.2 is $8 in and $40 out, the highest of the four. Claude Opus 5.6 is $4 and $20, Claude Sonnet 5.6 is $2 and $10, and Claude Haiku 5.5 starts from $0.10 and $0.50. The extra money doesn't buy room, because all four have a 1M-token context window and 128K max output."

"Then why use it at all?"

"The market study is the work it's built for: hard reasoning and long-horizon agentic tasks. The agent runs for hours, does multistep deep research, and hands over a finished deck or spreadsheet."

Priya asked whether Claude Mythos 5.2 would do better.

"It has identical capabilities, specifications and pricing. It's limited to organizations verified through Anthropic's verification programs, such as the Cyber Verification Program. You apply to the program that covers your use case or contact your account team."

"We call Claude through Amazon Bedrock. Is the ID `claude-fable-5-2`?"

"Not on bedrock-runtime. There it's `global.anthropic.claude-fable-5-2`. The short form is for the Claude API, Microsoft Foundry, Claude Platform on AWS, and Claude Models on Google Cloud, whether Google managed or Anthropic managed."